Every testing cycle, Tomasz in internal audit rebuilds the same spreadsheets: a list of controls to test, the samples chosen for each, and a workpaper recording the results. He copies last quarter's file and clears the cells by hand.

The `/sox-testing` skill in Claude Cowork's Finance plugin is built for this Sarbanes-Oxley (SOX) work. It generates SOX sample selections, testing workpapers and control assessments, and it arrives already structured to list the controls to test and to build the workpapers. Tomasz adds the Finance plugin, which ships with `/sox-testing` alongside other close and compliance skills, and treats the skill as his starting point. If an admin manages plugins at his company, the Finance plugin may not be available to him yet.